**What a Managed Agents session can be seeded with**

A new session in the Claude Managed Agents beta can open with a user's message or with an outcome definition, and nothing else. System-level context (`system.message`) and tool results of every kind are excluded from the creation request. The two permitted types are `user.message` and `user.define_outcome`, and the list they go in is `initial_events` on CreateSession.

```json
{
  "agent": "agent_abc123",
  "environment_id": "env_abc123",
  "initial_events": [
    { "type": "user.message", "content": [{ "type": "text", "text": "Hello" }] }
  ]
}
```